Reviewing a large change that moves her team's service to a new architecture, Amara, a staff engineer, realizes that the instructions the team wrote for its AI coding tool still describe the old design. Nobody thought to update them.

Those instructions live in CLAUDE.md, a special file that Claude automatically pulls into context when starting a new conversation in Claude Code. Anthropic's guide "Scaling agentic coding across your organization" advises version controlling it like documentation, which means treating CLAUDE.md changes with the same rigor as documentation updates.

In practice, the guide says to include CLAUDE.md updates in pull requests on three occasions: when architectural decisions change, when new development patterns emerge, and when team conventions evolve. Amara's case is the first of these, so she asks the author to add the CLAUDE.md update to the pull request.